Nothing signals the end of a background Bash or PowerShell command run through Claude Code's `claude mcp serve`. The output file gets no final line from Claude Code, and the MCP client isn't told when the process stops. The client has to supply its own end marker by adding a fixed string to the end of the `command` value, then watching the output file for it. In practice that means an `echo`, such as `npm test; echo DONE`, where `DONE` in the file means completion.